# Practice problems: predict the result of a Claude Tag Bundle update

These exercises use the Python SDK and the Claude Tag API, which is in beta for Claude Enterprise organizations only. A Claude Tag Bundle lists the GitHub repositories Claude may use from Slack. Retrieve and update both return an object like this starting state, where `repositories` is the write access list and `read_only_repositories` is the read-only list:

```json
{
  "type": "bundle_repositories",
  "bundle_id": "capp_011CZkZjLP1cWxj5EtMmdgbq",
  "repositories": ["acme-labs/*", "acme/api"],
  "read_only_repositories": ["acme/docs"]
}
```

**Problem 1.** What does this call change?

```python
client = anthropic.Anthropic()

client.beta.organization.claude_tag.bundles.repositories.update(
    "capp_011CZkZjLP1cWxj5EtMmdgbq",
    repositories=["acme-labs/*", "acme/api", "acme/web"],
)
```

*Answer:* It adds `acme/web` to the write access list. The existing entries are repeated because an update removes anything left out of a list it sends. The response still shows `"read_only_repositories": ["acme/docs"]`.

**Problem 2.** Continuing from Problem 1, which arguments make `acme/api` read-only?

*Answer:* Both lists go in one update: `repositories=["acme-labs/*", "acme/web"]` and `read_only_repositories=["acme/api", "acme/docs"]`.

**Problem 3.** Can a repository in the `acme-labs` GitHub organization be added to the read-only list while `acme-labs/*` stays in the write access list?

*Answer:* No. The lists can't overlap, so the `owner/*` entry that covers the repository must be replaced too.

**Problem 4.** A script saved the list last month, and `acme/api` has since been renamed. Is it safe to resend the saved list?

*Answer:* No. If another repository took the name `acme/api`, the former name can grant access to that repository. Refresh the stored names from a new read before updating.